Deriving a second Claude API client with a different credential leaves no trace of the first credential on the copy. In Python SDK v2 that holds for any pairing of kinds. The base URL and headers supplied by the old config or profile leave too, replaced by the new credential's, though an explicitly passed base URL remains. TypeScript SDK v1 swaps as well, so `apiKey: null` is unnecessary beside `authToken`. The methods are `withOptions()` in TypeScript and `copy()` or `with_options()` in Python.

```python
token_client = client.with_options(auth_token=token)
```